# Forum thread: "My interactive fiction game freezes while Claude summarizes"

**Original post.** My text adventure runs on the Claude API. I added compaction on demand (the beta feature where I request a server-written summary that replaces older turns). It works, but players stare at a spinner, the narrator loses the exact wording of the last scene, and the summary forgot the player's inventory. Should I switch to compaction at a token threshold?

**Accepted answer.** Switching would not remove the spinner. Threshold compaction, also in beta, executes inside the request that reaches the token trigger, so it has no background mode. Of the two server-side kinds, on-demand is the one for an app that can't pause. A summarizer of your own could run in the background too, in your code.

What you built is the basic loop, which summarizes the whole conversation while the application waits. Two options change that, and they can be used together:

- **Compact in the background.** The request runs while play continues, and you swap the block in when it arrives.
- **Keep recent turns.** The summary covers only the older turns, and the last scene reaches Claude word for word.

For the inventory, write your own summarization prompt and tell it to list carried items. It replaces the default prompt.

**Follow-up from the poster.** Where does the block go, and what about very long games?

**Reply.** Put the returned compaction block first in `messages`, and take out the messages it summarizes. Don't borrow the threshold habit, where you append the response as usual and the API drops everything before the block. For long games, a conversation that already starts with a compaction block can be compacted again once it has grown.